Reading 500,000 tokens from the prompt cache costs $0.10 on Claude Opus 5.5, where sending them uncached would cost $2.00. Those amounts follow from list prices of $0.20 and $4.00 per million tokens, a ratio of 0.05x. A developer who hard-codes that ratio and then switches to a different Claude model may misprice cached input, because the cache-read multiplier is model-specific and 0.05x is the value for Claude Opus 5.5.